The upgrade script for a home-renovation planner has a line that sleeps briefly between "no sessions running" and "stop the sandboxes." The number was picked at random, and the developer worries about the project notes that agents save between conversations.

On Docker Compose, self-hosted Claude Managed Agents has a rule for that pause. Idle sandboxes need time to save their memory store files, so the wait is 1 minute longer than `CMA_SANDBOX_MAX_IDLE`. The value to read is the one in the old release's `.env`. With the default setting, the wait is 2 minutes.

The developer looks up the value, adds a minute, and puts the result in the script. After the pause, `docker compose stop sandbox` runs in the old Compose directory while the server is still up.